# How a dynamic workflow runs under the Python Agent SDK

A dynamic workflow is a Claude Code feature in which a script, rather than Claude's turn-by-turn judgment, decides which subagents run. It requires Claude Code v2.1.154 or later, and `claude-agent-sdk` 0.2.90 and later bundle a compatible CLI, so a Python program can start one.

The launch is a single tool call. Claude writes a complete JavaScript orchestration script for the task and passes it to the `Workflow` tool. The runtime then executes the script in the background.

The script coordinates and does nothing more. It has no access to the filesystem or the shell; any reading, writing or command execution is done by the agents it spawns.

Background execution does not silence the Python side. The stream returned by `query()` remains open for the whole run, and progress events come through it while the agents work.

One consequence catches new users. Launching the workflow counts as one turn and completing it counts as another, and the stream yields a `ResultMessage` per turn. The first belongs to the launch; the final result is carried by the last. Code should overwrite its stored value each time and report only after the loop ends:

```python
result = None
async for msg in query(prompt=prompt, options=options):
    if isinstance(msg, ResultMessage):
        result = msg.result   # the latest one wins
print(result)
```

For the launch to happen at all, `options` must list `"Workflow"` in `allowed_tools`, and the prompt must ask for it in plain words, such as "use a workflow to…".